**Q: While reviewing a shared env file I found `ANTHROPIC_GOOGLE_CLOUD_BASE_URL`. What does it control, and should I care that nobody remembers adding it?**

You should care. The variable sets the base URL for Claude Models on Google Cloud (Anthropic managed), and it has two effects.

First, once it's set, the SDK client (in beta) no longer requires a workspace ID. The client raises its error only when the workspace ID and the base URL are both absent.

Second, in the `ant` CLI this variable, like the flag `--google-cloud-base-url`, overrides the URL that requests go to, and that URL receives your Google token. An unexplained value therefore means the token is sent to an address that nobody chose on purpose. Unset it if it's a leftover:

```bash
unset ANTHROPIC_GOOGLE_CLOUD_BASE_URL
```